An organization that wants every developer's Claude Code to follow a central configuration does not have to build out device management first. The configuration can be stored with Anthropic and pulled down automatically by each client, provided the user signs in with an eligible credential on a platform where this kind of delivery is supported. This mechanism is called server-managed settings, and it comes with the Claude for Teams and Claude for Enterprise plans.